**How to give a Claude Managed Agent a fraud-ring check with `$graphLookup`**

These steps use two Python functions from the MongoDB Atlas recipe in the Claude Cookbook (June 22, 2026). The recipe's fraud-review agent reaches its retrieval builders through custom tools, and each builder returns only a list of aggregation stages, so you can copy one into your own agent's tools and collection.

**Step 1: build the traversal.** Start from the transactions that an account sent, then follow the money from each recipient to the transactions which that recipient sent.

```python
def build_graph_pipeline(
    account_id: str, *, max_depth: int = 4, collection: str = "transactions"
) -> list[dict]:
    return [
        {"$match": {"sender.account_number": account_id}},
        {
            "$graphLookup": {
                "from": collection,
                "startWith": "$recipient.account_number",
                "connectFromField": "recipient.account_number",
                "connectToField": "sender.account_number",
                "as": "chain",
                "maxDepth": max_depth,
                "depthField": "depth",
            }
        },
    ]
```

Pass `collection` if yours is not named "transactions", and `max_depth` if 4 does not suit you.

**Step 2: run it with pymongo.** Call `coll.aggregate(build_graph_pipeline(account_id))`. Each output document holds its linked transfers in `chain`.

**Step 3: reduce the chain to signals.** Call `summarize_ring(graph_doc, seed_account=account_id)` on an output document. It returns five fields:

- `network_size`: the number of entries in `chain`.
- `unique_accounts`: the distinct senders and recipients in those entries.
- `circular_flow`: true when some recipient is the seed account.
- `layering`: true with 5 or more transfers under 1000.
- `suspicious_patterns`: true with circular flow, layering, or a `network_size` of at least 3.

**Step 4: return the result.** In a host-side custom tool, send the summary to the session as a `user.custom_tool_result` event.